# Code review: a PDF citation highlighter for the Claude API

This review covers a Python script that sends a PDF to the Claude API (`claude-sonnet-5-5`) with citations enabled, then marks the cited passages using the PyMuPDF library (`fitz`). The comments compare it with the Claude Cookbook's Citations notebook.

**Comment 1: file reading.** The draft has `pdf_data = open(pdf_path).read()`. The PDF should be read in binary mode and sent as a base64 string:

```python
with open(pdf_path, "rb") as f:
    pdf_data = base64.b64encode(f.read()).decode()
```

**Comment 2: collecting citations.** The draft loops over `content.citations` for every block in `response.content`. Some blocks have no citations, so guard the access, and keep only `page_location` citations, the type that refers to PDF pages:

```python
pdf_citations = []
for content in response.content:
    if hasattr(content, "citations") and content.citations:
        for citation in content.citations:
            if citation.type == "page_location":
                pdf_citations.append(citation)
```

**Comment 3: the search string.** The draft passes `citation.cited_text`, the passage quoted from the PDF, straight to `search_for`. Sample output shows trailing spaces and `\r\n` breaks in that field. Drop any `\u0002` characters with `replace` and apply `.strip()` first.

**Comment 4: finishing the annotation.** The draft calls `add_highlight_annot` and stops. For a yellow highlight, set the stroke color to `(1, 1, 0)` and call `update()` on each annotation. With the file opened by `doc = fitz.open(pdf_path)` and `page` set to a cited page, the inner code should read:

```python
text_to_find = citation.cited_text.replace("\u0002", "")
text_instances = page.search_for(text_to_find.strip())
if text_instances:
    for inst in text_instances:
        highlight = page.add_highlight_annot(inst)
        highlight.set_colors({"stroke": (1, 1, 0)})
        highlight.update()
```

**Comment 5: saving.** Nothing writes the result to disk. After all citations are processed, add these two lines, with `output_pdf_path` naming the new highlighted file:

```python
doc.save(output_pdf_path)
doc.close()
```